# Briefing: on-demand loading in the single-agent-loop-kit

Anthropic's single-agent-loop-kit moves a multi-agent system toward one main agent that loads skills and tools when it needs them. Its fold step, which converts a subagent into a skill and tools, gives guidance on four parts of that loading.

**The mechanism.** A harness may have no way to load skills on demand. The kit then adds one: the system prompt lists every skill's name and description, and a `load_skill` tool returns the body of the skill the agent asks for. The file `templates/skill_loader.py` demonstrates this in about forty lines.

**The description.** Until a skill is loaded, its description is all the agent has seen of it, so the kit gives the description the most weight. It should state what the skill covers and when to load it, using the words a user would use, in a sentence or two. It also has to differ from every other skill's description, because, according to the kit, two skills that sound alike will be picked at random.

**The body.** The text that `load_skill` returns should be written as one would brief a capable colleague. That means the goal, the non-obvious steps and the reason for each rule, with anything the model would do anyway left out.

**The tool list.** A fold hands the subagent's tools to the main agent. If the main agent ends up carrying more than about 30 to 50 tool definitions, the kit advises deferring the less common ones behind tool search, so that they are also loaded on demand.